On Kubernetes, the Idira Secure Workload Access (SWA) token used for Claude API federation can stay off disk if it is shared through memory. An `emptyDir` volume with `medium: Memory` does this when mounted at `/run/swa-agent/anthropic` in the application container and in the container that writes the token. That writer shares the workload's user, finds `helper.conf` in its working directory (a ConfigMap is one way to mount it), and executes `spiffe-helper -config helper.conf`. It is the spiffe-helper sidecar.